**`.catch` handler limit in Claude Code mods**

A `.catch` handler in a Claude Code mod has an execution time limit of its own, and the value depends on the Claude Code version. On v2.1.339 or later, the handler may run for 15 seconds. On earlier versions it gets 1 second. A mod is a plugin whose hooks module exports `register(on, options)`, and one meant to run on versions before v2.1.339 has to fit its `.catch` work into that single second.